**The sharing menu of a Claude project**

The sharing menu manages access to a shared project on Claude Team and Enterprise plans. It shows all current members along with their permission levels. To change someone's permissions, open the menu and select a new role for that member, such as "Can view" in place of "Can edit." For removal, the project creator clicks on the member's current role and selects "Remove access."